`taskSessionRetentionDays`, the key that deletes idle tasks in Claude Desktop on third-party (3P), also covers home-screen conversations that are tasks when Unified Claude is on, along with users' other tasks. `chatSessionRetentionDays` still covers Chat conversations. While `taskSessionRetentionDays` is unset, neither key deletes a home-screen conversation that is a task, even if `chatSessionRetentionDays` is set. If you use `chatSessionRetentionDays`, keep it and set `taskSessionRetentionDays` as well.